Fewer back-and-forth messages are needed in the Claude apps when Claude knows from the outset what you are trying to find out and which areas matter. Because the number of messages you can send depends on your Claude plan, this planning helps your allocation go further. For research and analysis, it means clearly defining your research question and focus areas at the beginning of the conversation.